**The MCP resources message flow**

The resources message flow in the Model Context Protocol (MCP), specification version 2026-07-28, runs between a client and a server in these steps:

1. The client sends `resources/list` and receives the list of resources.
2. It sends `resources/templates/list` and receives the resource templates.
3. It sends `resources/read` and receives resource contents.
4. It subscribes with `subscriptions/listen`, using `resourceSubscriptions`, and the server confirms with `notifications/subscriptions/acknowledged`.
5. The server sends `notifications/resources/updated` when a watched resource changes.
6. The client repeats `resources/read` to obtain the updated contents.